Daniel's lobby kiosk app is supposed to join a call and silence its own microphone. He fetched the audio object at startup, before joining, and the mute line now misbehaves. The Zoom plugin's guide to the Zoom Windows Meeting SDK explains the cause under the rule "Don't Cache Too Early": controllers, the per-feature objects reached from the meeting service, return `nullptr` when the client is not in a meeting. A pointer saved before `Join` might therefore be null.

The correct order is to join, wait for the `MEETING_STATUS_INMEETING` callback, get the controller, and check it:

```cpp
meetingService->Join(joinParam);
// ... wait for MEETING_STATUS_INMEETING callback ...
IMeetingAudioController* audioCtrl = meetingService->GetMeetingAudioController();
if (audioCtrl) {
    audioCtrl->MuteAudio(0, true);
}
```

The user ID `0` passed to `MuteAudio` means self.